An owner on a Claude Team or Enterprise plan who links a GitHub repository to an organization plugin marketplace doesn't need to start the first sync, because it runs as soon as the repository is connected. To pull in later changes on demand, an admin clicks "Re-sync" on the marketplace, which works at any time. An owner who wants updates to happen only on request can disable the option named "Sync automatically" while creating the GitHub marketplace. That option starts out enabled.